`results.jsonl`, the file of per-case rows written by an eval runner, becomes the direct basis of the deliverable in the claude-api skill's build-eval workflow when neither `node` nor `bun` is installed. The report builder cannot run, so a markdown table is computed from those rows. It lists the case, the split and, for each variant, the mean of the primary metric over the reps (repeated runs of a case) whose status is ok. These numbers match what `trajectory/scores.tsv` would hold. The trace file paths are delivered alongside the table, and hand-rolled HTML remains off limits.